**When Claude Mythos 5.2 refuses, we retry the same conversation on an older fallback model. The retry succeeds, so I figured it saw everything. Did it?**

It saw your messages but not Claude Mythos 5.2's thinking. No earlier-released model reads thinking blocks from Claude Mythos 5.2 or Claude Fable 5.2, whether that is Claude Fable 5.1, Claude Opus 5.5 or a refusal-fallback model. The Claude API leaves those blocks out of that one request, with the reason `model_binding_mismatch`. Success proves nothing here, because this drop returns 200 whether `prefix_mismatch_behavior` is `"error"` or `"drop_block"`. Your `messages` array isn't edited, so the blocks remain in your stored history. Claude Opus 5.6 is different from those earlier models: it does read blocks from Claude Fable 5.2 and Claude Mythos 5.2.